**`createScheduledMeeting` in the Zoom plugin's `MeetingManager`**

`createScheduledMeeting(topic, startTime, duration = 60)` is a method of `MeetingManager`, the example class in the partner-built Zoom plugin's meeting-lifecycle file (anthropics/knowledge-work-plugins). It creates a Zoom meeting of `type: 2`, the value for a scheduled meeting with a fixed date and time. The `duration` argument defaults to 60. Three settings are fixed in the method: `join_before_host: false`, `waiting_room: true` and `auto_recording: 'cloud'`.

```javascript
const meetingData = {
  topic,
  type: 2,
  start_time: startTime,
  duration,
  settings: {
    join_before_host: false,
    waiting_room: true,
    auto_recording: 'cloud'
  }
};
```